**I've been running an analysis through the Sigma connector in Claude and my teammates want to see it. Am I right that it stays in the chat and I'd have to rebuild it myself in Sigma?**

No, rebuilding it by hand isn't required. With the Sigma connector for Claude, you can have Claude build a Sigma workbook, which saves your analysis in a dashboard that you can share with others. The sequence described in the Claude marketplace listing starts with exploring, searching, and querying your Sigma data from the Claude interface, and the workbook comes afterward as the way to keep and distribute the result. Among the connector's tools is one named `build_workbook`.